Before her team installs a memory add-on for Cowork, an operations lead wants an inventory of what comes in the package and whether any part is triggered by an event instead of a request.

The marketplace listing for the Cowork Memory plugin shows seven skills, each meant for a particular kind of job. `cowork-mem` provides persistent memory across sessions, `do` executes a task using memory for context, and `knowledge-agent` answers questions from accumulated project memory. `make-plan` creates a work plan from past sessions, `mem-search` searches memory, `smart-explore` explores a project or codebase, and `timeline-report` generates a chronological report across sessions.

One further component answers her second question. Cowork Memory includes a hook, a piece tied to an event, named `PostToolUse`, which runs after a tool call. Her inventory therefore has seven skills and one hook.